**Generated agent-team code that looks different from last month's**

Darius builds a research product in which several Claude agents split up a job. He asks Claude Code to scaffold a new team and notices that the result no longer matches an older project of his, which was built on `coordinator`.

The scaffolding comes from the `/claude-api` skill in Claude Code. Version 2.1.309 (October 22, 2026) changed that skill to build Managed Agents subagent teams on `multiagent_20261001` instead of `coordinator`, with dynamic workflows on by default. The difference Darius sees is therefore expected. When he uses `/claude-api` on that version to set up a Managed Agents subagent team, he should find `multiagent_20261001` where `coordinator` used to be, and dynamic workflows enabled as the default. Running `claude --version` tells him whether his installation includes the change.